A property management startup built a tenant help assistant on Claude Managed Agents (beta). During testing, the developer noticed it running shell commands to answer a question about a lease, although it was only supposed to read a file and draft a reply.

The cause is a default. The agent toolset, `agent_toolset_20260401`, turns on all eight built-in tools unless you say otherwise:

- `bash` runs any command, including requests to allowed hosts.
- `write` and `edit` change files in the sandbox.
- `read`, `glob` and `grep` read files in the sandbox.
- `web_fetch` and `web_search` return pages and search results from the web, through Anthropic's servers.

The fix is to start from nothing. Set `default_config.enabled` to `false`, then list in `configs` only the tools the job requires. In Python:

```python
toolset = {
    "type": "agent_toolset_20260401",
    "default_config": {"enabled": False},
    "configs": [
        {"name": "read", "enabled": True},
        {"name": "write", "enabled": True},
    ],
}
```

This tenant assistant now holds two built-in tools, and `bash` is off.